**It looks like stream ingestions in the Zoom Video SDK API are created at a top-level path and not under a session. Is that so?**

That's right. Stream ingestions have their own path, `/videosdk/stream_ingestions`, where POST creates one and GET lists them. A single ingestion is addressed by `streamId` at `/videosdk/stream_ingestions/{streamId}`, which takes GET to read it, PATCH to update it and DELETE to remove it. There is also one session-scoped call: `GET /videosdk/sessions/{sessionId}/stream_ingestions` lists the streaming ingestions for that session. The inventory in the partner-built Zoom plugin for Claude groups all of these under the Sessions tag, even the ones whose paths contain no session ID.